**`subscriptions/listen` in MCP**

`subscriptions/listen` is the Model Context Protocol (MCP) request, in protocol version 2026-07-28, that a client sends to open a long-lived notification stream from a server. The request includes a `notifications` filter that names the event types the client wants. Change notifications are opt-in, so a client receives them only after asking this way. A filter for tool list changes looks like this inside the request's `params`:

```json
"notifications": {
  "toolsListChanged": true
}
```